# Worked example: one long Claude Tag thread, two different errors

Priya has been working with Claude Tag, which is Claude in Slack channels and DMs, in a single thread on a large task.

**First error.** Partway through a step, Claude posts:

> I hit repeated API server errors. I'll retry automatically in about 2 minutes — no need to do anything. Mention me to retry sooner.

The API serving her session (the run of work behind the thread) returned errors repeatedly, and nothing she and Claude had done is lost. She leaves the thread alone, and the conversation wakes by itself. The errors persist, so Claude announces another retry with a longer wait. A conversation wakes this way up to three times, and the stated wait grows each time.

Priya thinks about typing a side comment, but a newer message from her in the thread would cancel the pending retry. Since she wants an earlier attempt anyway, she mentions `@Claude` in the thread, and the task continues.

**Second error.** After much more back and forth, Claude posts:

> This conversation is too long for me to process and I couldn't finish this turn — please start a new thread to continue.

A mention worked last time, but it can't work here. The thread now holds more than one session can take in, and that condition is permanent for this thread. Priya writes a short summary of where things stood, starts a new thread, pastes the summary, and mentions Claude. The summary is optional, and the new thread is the fix.

Had she been in a DM with Claude, the message would have ended with "Click *New Chat* in the top right to start a fresh session".